`urn:ietf:params:oauth:grant-type:jwt-bearer` is the grant type that Claude uses in Enterprise Managed Auth, which connects users on Claude Team and Enterprise plans to an MCP connector without OAuth consent. Your authorization server accepts it at the token endpoint and lists it in `grant_types_supported` in its RFC 8414 metadata. The ID-JAG (Identity Assertion JWT Authorization Grant) profile goes in `authorization_grant_profiles_supported`:

```json
{
  "issuer": "https://auth.example.com",
  "token_endpoint": "https://auth.example.com/token",
  "grant_types_supported": [
    "authorization_code",
    "refresh_token",
    "urn:ietf:params:oauth:grant-type:jwt-bearer"
  ],
  "authorization_grant_profiles_supported": [
    "urn:ietf:params:oauth:grant-profile:id-jag"
  ]
}
```